**Python snippet for per-model cost, split by what we were charged for?**

Group by three dimensions on the cost endpoint of the Usage and Cost Analytics API (beta):

```python
client = anthropic.Anthropic()

rows = client.beta.organization.analytics.cost.list(
    starting_at="2026-09-01T00:00:00Z",
    ending_at="2026-10-01T00:00:00Z",
    group_by=["model", "cost_type", "token_type"],
)

for row in rows:
    print(
        f"{row.group.model} {row.group.cost_type} {row.group.token_type}: {row.cost.amount}"
    )
```

Each model produces five rows whose `cost_type` is `tokens`, one per token type, with `cache_read_input_tokens` among them. It also gets a single row each for `web_search`, `code_execution`, and `session_usage`. `row.cost.amount` is a decimal string in cents, after discounts and before credits. With this grouping, `requests` is `null` on every row.